Every time Fatima edits the Claude Code mod her data team shares, she opens a session and tries its behavior by hand to see whether anything broke. A mod, which is a plugin directory, can carry automated tests instead. Files whose names end in `.test.ts` or `.test.tsx` are tests, and this command runs them:

```bash
claude plugin test
```

Fatima names her new test file so that it ends in `.test.ts`, adds it to the mod, and runs the command after each edit. These files are optional. A mod needs only its manifest `.claude-plugin/plugin.json`, `hooks/hooks.json`, and its hooks module, plus a types file if it uses `$.state` or adds a namespace, so a mod with no tests is still complete.